**I tried putting my store's name, "User Preferences", in the URL to retrieve a Managed Agents memory store on Amazon Bedrock. Isn't that how you look it up?**

The lookup uses the ID, not the name. The beta Retrieve a Memory Store endpoint on Amazon Bedrock has exactly one path parameter, `memory_store_id`. It is a string holding the ID of the memory store to retrieve, and such IDs carry the prefix `memstore_`. A sample value is `memstore_01Wf3kQ8tZxB2mVr7HcJ4aNd`.

The path template is `/anthropic/v1/memory_stores/{memory_store_id}`, so the corrected request line looks like this:

```
GET /anthropic/v1/memory_stores/memstore_01Wf3kQ8tZxB2mVr7HcJ4aNd
```

The name appears in the response as the `name` field, alongside `id`.